Mei handles build tooling for a team that uses Claude on Amazon Bedrock from TypeScript. She has two chores. A developer wants to install the SDK straight from its code repository, and her diagnostics script finds the installed SDK's metadata by digging through folders on disk.

Anthropic's TypeScript Bedrock SDK, `@anthropic-ai/bedrock-sdk`, covered these in releases three years apart. Version 0.5.0 (2023-11-21) allowed installing the package directly from GitHub. Version 1.3.0 (2026-12-09) added support for importing `package.json`, the package's manifest file, from each package.

The GitHub install has therefore been allowed since 0.5.0. To replace her folder search with an import of `package.json`, Mei needs 1.3.0 or later. Coming from a 0.x release, she should plan for version 1.0.0 (2026-10-21), whose support for API version 2026-10-21 was a breaking change.